**Markdown files in `.claude/commands/`**

A project may contain a `.claude/commands/` folder of plain Markdown files, and Claude Code and the Claude Agent SDK turn the name of each file into a slash command. The behavior matches that of a skill, so the difference lies in the format: one flat file instead of a directory holding `SKILL.md`. Skills are the recommended replacement for this earlier format, whose entries are called custom command files.